An event-ticketing company connects its self-hosted Claude Managed Agents server to a Foundry resource named `tickets-ai`. Later, the network team puts a proxy in front of that resource, and the developer has to route model calls through it.

The `foundry` provider offers two ways to locate a resource, and only one may be set. The first is `inference.foundry.resource` (`CMA_INFERENCE__FOUNDRY__RESOURCE`), the resource's name. Calls go by default to `https://<resource>.services.ai.azure.com/anthropic`:

```yaml
inference:
  provider: foundry
  foundry:
    resource: tickets-ai
```

The second is `inference.foundry.base_url` (`CMA_INFERENCE__FOUNDRY__BASE_URL`), which reaches the resource at another address, such as a proxy. The URL ends in `/anthropic`. For the proxy, he deletes the `resource` line and puts the URL in its place, since the two aren't set together:

```yaml
inference:
  provider: foundry
  foundry:
    base_url: https://proxy.example.com/anthropic
```